`enforcement_status[]=restricted` and `enforcement_status[]=banned` are the list filters for catching up on enforcement actions that webhooks never announce. In the Claude API's organization webhooks beta, an action that opened before you registered your endpoint, or before Anthropic turned on event delivery for your organization, gets no `user_profile.enforcement_action_opened` event. It still appears on the user profile, so listing profiles with these filters finds it. Delivery of user profile events isn't live, so Anthropic doesn't currently send that event type at all.